The topic being looked up decides which of two Claude API thinking pages to read. Setup steps, effort levels and Claude Opus 5.6 examples point to adaptive thinking, at `https://platform.claude.com/docs/en/build-with-claude/adaptive-thinking.md`. Questions about the requirements on `budget_tokens`, or about the parameters of the feature it belongs to, point to extended thinking, at `https://platform.claude.com/docs/en/build-with-claude/extended-thinking.md`. The two features do not share a single page.